Waiting out a rate limit and resending the request is work that a raw HTTP client for Claude Managed Agents (beta) has to implement itself: spot the `429` status, read the number of seconds in `retry-after`, pause, then try again. Developers who call the same endpoints through the Anthropic SDK can skip that logic, because reading the header and retrying is already built into the SDK.